A beekeeping advice app wants to scroll its hive manual to the passage behind each answer. The manual goes to the Claude Messages API as a `search_result` block (citable content with a source and title) whose `content` array has three text blocks: spring inspection, swarm signs and winter feeding. A citation comes back like this:

```json
{
  "type": "search_result_location",
  "cited_text": "Swarm signs: Look for queen cells along the frame bottoms.",
  "source": "https://bees.example.com/manual",
  "title": "Hive Manual",
  "search_result_index": 0,
  "start_block_index": 1,
  "end_block_index": 2
}
```

The two block indices mark a range in `content`. `start_block_index` counts from 0 and is included, whereas `end_block_index` is exclusive and always the greater of the two. The pair 1 and 2 therefore covers the second block only, and winter feeding is not part of it. In Python the range is the ordinary slice `content[start_block_index:end_block_index]`, and `cited_text` holds exactly the text of those blocks, joined together.